The fast decision tree in the Zoom Phone preflight runbook, part of the partner-built Zoom plugin for Claude, begins with a Smart Embed symptom. Smart Embed is the Zoom Phone integration surface that loads through an iframe/script. When its iframe is visible but no events arrive, the decision tree points to two causes: a missing init sequence or bad origin filtering.